**Tool count of the Asana plugin**

The Asana plugin connects Claude Code to Asana's work management platform and, according to its listing in the Claude plugin marketplace, supplies more than 30 tools ("30+") for project and task management. Those tools are driven by natural language commands, which the user gives directly in the development environment.